**Q: Weird bug: my Python dedupe code for Claude Managed Agents (beta) adds every ID from `events.list` to a set, and then some events get filtered out when they show up on the live stream. What am I doing wrong?**

You are probably marking queued events as seen. An entry in the session's event history with no `processed_at` value hasn't been processed yet, and the SSE stream delivers it once it is. If its ID is already in your set, the streamed copy is discarded. Skip such entries entirely, neither yielding them nor recording the ID:

```python
history = client.beta.sessions.events.list(session_id=session_id)
for ev in history:
    if not ev.processed_at:
        continue  # still queued
    seen.add(ev.id)
    yield ev
```

Only processed history events belong in `seen`.